Claude for Manufacturing includes 17 skills, and Anthropic says they are built to end with a person's review before work reaches a customer or supplier. The plugin drafts quotes, quality reports, and supplier requests from a company's existing systems. Review by a person is the final step the skills are designed around, ahead of anything going to those outside parties.